**Why each token in a skill has a cost**

Conversation history, system context and other active skills all share an agent's context window, and whatever is added to that window has to compete with them for attention. This matters to anyone writing Agent Skills, because activation brings in the skill's instructions whole: the entire body of `SKILL.md` is loaded, not an excerpt of it.